The purpose of `input_examples` in a Claude API tool definition is to give Claude example input objects that demonstrate how to call the tool. Availability follows where the tool runs. User-defined tools accept it, as do Anthropic-schema client tools, meaning tools whose schema Anthropic defines and whose execution your application handles. Three client-side tools are excluded: `computer_toolset_20260801`, `browser_toolset_20260801`, and the wait tool. Server tools, which run on Anthropic's infrastructure, don't support it.